# Memo: why token spend shifts after moving a Claude Opus workload to Claude Fable 5.2

To the team forecasting our Messages API costs: several things move the numbers when traffic goes to `claude-fable-5-2`.

Output tokens can rise first. Claude Opus 4.8 does no thinking unless asked, while Claude Fable 5.2 runs adaptive thinking on a request that omits the `thinking` field. Thinking is billed as output and counts against `max_tokens` together with the response text, so limits sized for the reply alone need another look. Lowering `effort` reduces thinking. The right level comes from a fresh sweep on our own evals, not from the value tuned for Claude Opus 4.8. That sweep sits alongside the Claude Opus 5 migration checklist, which we follow with `claude-opus-4-8` as the ID being replaced.

Caching reaches shorter prompts. Claude Fable 5.2 caches from 512 tokens, half the 1,024-token minimum of Claude Opus 4.8. Prompts between those sizes can start creating cache entries without any code change.

Fast mode costs nothing extra unless requested. Requests with `speed: "fast"` can run in fast mode on Claude Fable 5.2 at fast mode prices, so `speed` should be removed wherever we don't want that. Claude Opus 4.8 returns an error for the setting, and retries sent there must omit it.

Jobs still on Claude Opus 4.6 or earlier have two more effects. The same text can take more tokens, so prompts need recounting, followed by a review of `max_tokens` (`maxTokens` in Java and PHP, `MaxTokens` in C# and Go) and compaction triggers. Images bring higher resolution and token cost, and code that rescales coordinates needs updating.